**Q: I mostly write Node code and I'm new to agents. Could someone show me a bare-bones TypeScript script for the Claude Agent SDK?**

Import `query` from `@anthropic-ai/claude-agent-sdk` and consume it with `for await`, passing a single object that holds `prompt` and `options`. This script asks Claude to check `utils.py` for crashes and repair them, with `Read` and `Glob` pre-approved and file edits auto-approved:

```typescript
import { query } from "@anthropic-ai/claude-agent-sdk";

for await (const message of query({
  prompt: "Review utils.py for bugs that would cause crashes. Fix any issues you find.",
  options: {
    allowedTools: ["Read", "Glob"],
    permissionMode: "acceptEdits"
  }
})) {
  if (message.type === "result") {
    console.log(`Done: ${message.subtype}`);
  }
}
```

The loop uses top-level `await`, so a new project should set `"type": "module"` in `package.json`. In an existing CommonJS project, name the file `agent.mts` rather than `agent.ts`. Node.js 18.14+ is required.